**Q: After upgrading Anthropic.Vertex I diffed our outgoing requests, and characters like `<` and `&` now appear literally where we used to see `\uXXXX` escapes. Did something break?**

Nothing broke. Version 1.0.6 of Anthropic.Vertex, the Vertex AI package of the Anthropic C# SDK, shipped on 2026-12-09 with a performance improvement that allocated less memory for large image and PDF requests. As part of that change, request bodies stopped escaping `+`, `<`, `>`, `&`, `'`, backticks and most non-ASCII text as `\uXXXX` sequences.

The JSON means the same as before; only the way those characters are written differs. Note that the change covered most non-ASCII text, not all of it, so seeing an occasional `\uXXXX` escape in a body is consistent with the new behavior.